**Recognizing an agent limited to a fixed list of delegates**

Some agents in Claude Managed Agents (beta) hand tasks strictly to a named set of other agents and never launch a workflow run (a server-side background run of many agents in phases), whatever their system prompt requests. That behavior comes from the older form of the `multiagent` field, recognizable by an `agents` array:

```json
{"type": "coordinator", "agents": ["agent_abc123"]}
```

This is the `coordinator` type. Starting runs calls for moving the agent to `multiagent_20261001`, which is possible on platforms other than Amazon Bedrock.